**One flag per element: adding a custom tool beside the built-in toolset**

An agent that needs both Anthropic's built-in toolset and a tool of your own has two entries in its tools array. On the `ant` command line, each entry gets its own `--tool` flag on the beta command `ant beta:agents create`. The custom entry can look like this:

```sh
--tool '{type: custom, name: search_docs, description: Search the docs, input_schema: {type: object, properties: {query: {type: string}}}}'
```

A separate `--tool` with `type: agent_toolset_20260401` supplies the built-in set. Flags that append one element per use are called repeatable flags, and `--event` and `--message` also belong to that group.